**When Claude Code hooks disagree about a model change**

Picture two hooks evaluating the same requested model change in Claude Code, one approving and one wanting confirmation. Confirmation wins. Add a third hook that refuses, and the change is cancelled no matter what the other two said. The most restrictive answer prevails because conflicting decisions from PreModelSwitch hooks (Claude Code v2.1.251 and newer) are resolved in a fixed order, with `deny` first, `ask` second and `allow` last.